Delete a Memory Store and Archive a Memory Store are two distinct operations in the Claude Memory Stores beta API, each with its own method and path:

```
DELETE /v1/memory_stores/{memory_store_id}
POST   /v1/memory_stores/{memory_store_id}/archive
```

The first deletes the store named by `{memory_store_id}`. The second archives it.